Yusuf reviews contributions from strangers to an open-source library. He opens each download in VS Code without marking the folder as trusted, and he relies on his own scripts that fire during Claude Code sessions. He wonders whether a downloaded project's configuration could switch those scripts off or change which add-ons load.

His scripts are hooks and the add-ons are plugins. Claude Code 2.1.323 (November 12, 2026) changed this for two setups: VS Code sessions in an untrusted folder, and self-hosted runners under `--trust-workspace false`. In both, the repository's settings can no longer disable the user's hooks or turn plugins on or off.

Yusuf gets this behavior by leaving the folder untrusted. A teammate who operates the project's self-hosted runner gets it by running with `--trust-workspace false`. The change was reported for these two setups only.